**Giving a payroll-export agent its first job on your own server**

An accounting firm has a worker polling on its office server, yet the agent that should tidy payroll exports never does anything. Nothing has been queued for it yet.

In Claude Managed Agents (beta), a `self_hosted` environment acts as a work queue that your environment worker serves. To put work into it, you create a session that targets the environment and send that session a task as a `user.message` event. With the Python SDK:

```python
client = anthropic.Anthropic()

session = client.beta.sessions.create(
    agent=agent_id,
    environment_id=environment_id,
)

client.beta.sessions.events.send(
    session.id,
    events=[
        {
            "type": "user.message",
            "content": [
                {"type": "text", "text": "List the files in your working directory."},
            ],
        },
    ],
)
```

Here `agent_id` identifies the agent and `environment_id` identifies the self-hosted environment. Run this code from your own machine with your Claude API key, which should stay off the worker host, where tool calls could read it.